A retired middle school math teacher wants to suggest improvements to an open set of teaching tools on GitHub. She has never posted on the site before, and she wonders whether someone of her age and with no programming background will be treated with respect. The repository she has in mind is anthropics/k12-teacher-skills, Anthropic's public source code and evaluation framework for the agent skills included with Claude for Teachers.

Its Code of Conduct answers her directly. The project commits to providing a welcoming and respectful environment for everyone who participates, regardless of age, body size, disability, ethnicity, gender identity and expression, level of experience, nationality, personal appearance, race, religion, or sexual identity and orientation. Both age and level of experience appear on that list, so the commitment in anthropics/k12-teacher-skills covers a newcomer like her in the same terms as any long-time contributor.